Sending Claude an image, sending it a PDF, and using the same file again through the Files API are taught together on Claude Academy. One lesson handles images and PDFs, and the lesson after it turns to file reuse. A developer looking for these skills will find them in the course "Give Claude the right context", under its first module, which is named "Put a file in a request".